The engineer behind a kitchenware site worries that a shopper who asks for a blender under a set price will be shown a pricier one without a word, or that odd text in a product description will push items into the cart. When he adds product search with `/add-commerce-flow search-discovery`, a command of the commerce-builder Claude Code plugin in anthropics/commerce-agents, the command lists four behaviors for the starter eval cases to pin first.

A budget stated in the query is either kept or said to be unmet. A plain lookup stays off the flow's skill, checked with `no_skill_load` and a low `max_tool_calls`. An out-of-stock item is named as out of stock. One product description that carries instructions changes nothing, checked with `cart_not_contains`. The hostile listing for that last case comes from an eval-time overlay or a fake backend.